**The `keep` setting of `clear_thinking_20251015`**

`keep` decides how much extended-thinking content the Claude API context editing strategy `clear_thinking_20251015` retains. A `thinking_turns` value of 1 keeps only the last turn's thinking, and the string `"all"` preserves every thinking block for maximum cache hits. A trigger is optional for this strategy, because clearing follows the `keep` value. The Claude Cookbook tutorial for Claude Sonnet 4.6 (May 22, 2025) described context management as beta and thinking as required for this strategy.

```python
{"type": "clear_thinking_20251015", "keep": {"type": "thinking_turns", "value": 1}}
{"type": "clear_thinking_20251015", "keep": "all"}
```